**Two IDs and a `POST`: validating OAuth for MCP**

Given a vault ID and a credential ID, a setup script for Claude Managed Agents (beta) has the identifiers required to validate an OAuth credential used for MCP. The vault is the Anthropic-managed store, and the credential is the single secret in question. The script takes that credential's path, appends `/mcp_oauth_validate`, and sends it with `POST`. This operation, which handles one credential per request, is named McpOauthValidate.

```
POST /v1/vaults/{vault_id}/credentials/{credential_id}/mcp_oauth_validate
```